**Q: I'm trying to get my head around the agents in Harness Loop. Is it basically one agent in charge of each stage?**

Yes, that is how it is organized. The Harness Loop plugin by Thinh Le has five role agents, and each is the owner of one stage of its five-stage process for AI coding agents. The designer owns stage 1 (UI design), the architect owns stage 2 (technical design), the builder owns stage 3 (write), the reviewer owns stage 4 (review) and the verifier owns stage 5 (verify).

One detail to keep in mind is that a single role can have several instances at work. In stage 3, multiple builders run in parallel, one per area of the codebase, against the same contracts.